**Scenario: a team starts building Claude Code plugins**

A team decides to write its own Claude Code plugins and asks Claude to recommend automations using the claude-code-setup plugin. That plugin's claude-automation-recommender skill has a skills reference with a quick table of codebase signals and matching official skills. Building plugins leads to skill-development in plugin-dev, Git commits to commit in commit-commands, React/Vue/Angular to frontend-design in frontend-design, automation rules to writing-rules in hookify, and feature planning to feature-dev in feature-dev.

The first row applies here. Pre-built skills arrive with official plugins, which are installed with `/plugin install`, so the team installs plugin-dev. Besides skill-development, which helps create new skills with proper structure, plugin-dev brings five more skills. The team can turn to plugin-structure to understand plugin architecture, command-development to create slash commands and hook-development to build hooks for automation. For building specialized subagents there is agent-development, and mcp-integration covers integrating MCP servers into plugins.

Later the team wants automation rules. The hookify plugin answers that need with writing-rules, a skill for creating hookify rules. When the team plans a new feature, the feature-dev plugin offers its feature-dev skill, an end-to-end feature development workflow.

Once installed, a skill can start in either of two ways: Claude invokes it automatically when it is relevant, or a team member calls it directly by typing `/skill-name`.